A contract-comparison agent on Claude Haiku 5.5 and the Messages API adds up to 20,000 tokens between requests. Its developer turned on automatic shortening of the history, left the settings alone, and still sees requests billed at the higher long-prompt rate.

The setting to change is the `trigger` of compaction at a token threshold. Its default is 150,000, but Claude Haiku 5.5 bills every token at 5 times the price, output included, once a prompt passes 100,000 tokens, counting cache reads and writes.

Set `trigger` a little below 100,000 minus the prompt's largest growth between requests. For this agent, 100,000 minus 20,000 is 80,000, so the value goes slightly under that. In Anthropic's test with 10,000-token turns, a trigger of 90,000 cost 70% less per request than the default.